**Claude wrote a clumsy summary for one test ticket but picked the right category. Does Anthropic's sample evaluation count that as a miss?**

It counts as correct. The Python evaluation function in Anthropic's ticket routing guide judges only the intent, the category label that Claude returns in `<intent>` tags, and the summary plays no part in the check:

```python
correct = actual_intent.strip() == intent.strip()
```

Here `actual_intent` is the known label from your test case and `intent` is the label extracted from Claude's reply. Both strings have leading and trailing whitespace removed, and then they must be equal. A test ticket labeled `Order Tracking` passes when Claude's extracted intent is `Order Tracking`, whatever the summary says. The function still returns the summary next to `correct`, so you can read it yourself.